After several parallel requests to Claude have each returned an analysis, such as one for metal, one for polymer, one for ceramic and one for composite, something still has to turn them into a single answer. The application waits until every result has arrived, then makes one more request that contains all of the analyses and asks Claude to compare them and give a final recommendation. In a parallelization workflow, this closing request acts as the aggregator.